When an application needs Postgres, MySQL, Redis or MongoDB next to its services, or needs volumes and S3-compatible buckets for storage, those pieces can share private networking with the services themselves. This arrangement, which covers data stores, storage and application services on one cloud, is what Railway means by running the full stack, according to its listing in the Claude Marketplace on claude.com.